Driving an existing command-line tool through a shell is, in Anthropic's words, "a fast, lightweight integration path" for an agent. CLIs are one of three connection methods, alongside direct API calls and MCP, that Claude Managed Agents use to work with external systems.